A newly hired security lead at a regional grocery chain is asked for a roadmap: where should oversight of the company's AI agents begin, and where should it end up?

Anthropic's "Zero Trust for AI agents" guide marks both points. The beginning is documented policies and incident response procedures, which give an organization a governance baseline to build on. As governance matures, the goal is to move policy enforcement from periodic reviews into automated checks embedded directly in deployment pipelines.

The guide's three tiers trace that path. Foundation documents acceptable use and incident response policies. Enterprise adds a formal governance framework, including a cross-functional committee and regular policy reviews. Advanced integrates policy checks into deployment pipelines and detects violations automatically. The written policies come first because, as the guide argues, technical controls only enforce what governance defines.